# Four Mistaken Assumptions About Upgrading to Newer Claude Models

**"Instructions that demanded thoroughness can do no harm."** Prompts for earlier Claude models often carried anti-laziness wording, which urged the model to be more thorough or to reach for tools more aggressively. Claude 4.6 models are more proactive and might overtrigger on that wording. Reduce it during migration.

**"So a prompt should never ask for more."** Asking for a richer deliverable remains useful with current Claude models, because modifiers that request quality and detail can improve the output. "Create an analytics dashboard" can be followed by "Include as many relevant features and interactions as possible. Go beyond the basics to create a fully-featured implementation."

**"An old thinking setting will simply be ignored."** The Claude API does not ignore `budget_tokens` on Claude 4.7 and later models. Those models return a 400 error when the parameter is sent. From Claude 4.6 onward the recommended configuration is adaptive thinking, with effort governing thinking depth.

**"Tidying the conversation history is safe."** On Claude models with preserved thinking, it is not. Thinking blocks are the parts of an assistant turn that hold Claude's thinking, and every later one is invalidated by any of three actions: editing an earlier message, rebuilding the system prompt or the tools, or summarizing earlier turns in place. The next request can then get a 400 error. Use mid-conversation system messages and server-side context management in place of those edits.